**Q: I've handled plenty of separations. Why doesn't the termination-review skill simply list how many days an older worker gets to consider a release?**

There is no single number that fits every case. According to the `termination-review` skill in Anthropic's employment-legal plugin (claude-for-legal repository), the consideration period under OWBPA, the federal law covering releases for employees 40 or over, differs between an individual termination, a group reduction in force (RIF) and a group exit incentive. The rule also depends on the employee's age and the number of employees affected.

For that reason, the skill instructs Claude: "Do not state the day count from memory." Claude is to research the currently operative rule for the specific situation, look into any state-law analogs or parallel release requirements, cite primary sources and verify that they are current.